A graduate student has finished trying the openshell-policy demo from anthropics/claude-quickstarts on her laptop and wants the sandboxes and leftover files gone. First she presses Ctrl-C in each of the three terminals running the demo's services: the dispatcher, the reviewer and the audit collector. Then she deletes every sandbox matching the selector `app=openshell-policy` and removes the demo's state:

```sh
openshell sandbox list --selector app=openshell-policy --names | while read -r name; do openshell sandbox delete "$name"; done
rm -rf state/demo state/ocsf state/denied state/audit state/ledger.jsonl state/environments.yaml
```

These commands do not touch her workspace. The agents and environments that `make apply` created during setup stay there until she archives them in the Console, so that is a separate step she does by hand.